**I'm about to add Better Stack to Claude. Which skills come with the plugin?**

The Better Stack plugin in the Claude marketplace includes these skills: chart-alerts, chart-generation, chart-styling, collector-queries, connect-betterstack and dashboard-builder. The three whose names start with "chart" deal with alerts on charts, with chart types, units and settings, and with styling. Metrics queries for Better Stack Collector sources come from collector-queries. Setup is the job of connect-betterstack, which connects the Better Stack MCP server and checks that it works, while dashboard-builder is the guide for putting together Better Stack dashboards.